**Briefing: the CDS MCP plugin in the Claude marketplace**

CDS MCP is a plugin with its own listing in the Claude marketplace, at https://claude.com/marketplace/plugins/cds-mcp. The listing's one-line summary reads: "Model Context Protocol (MCP) server for AI-assisted development of CAP applications."

Two abbreviations in that summary carry most of its meaning. MCP stands for Model Context Protocol, and the plugin provides a server of that kind. CAP stands for the SAP Cloud Application Programming Model, so a "CAP application" is a project built on that SAP model.

**Purpose.** The plugin is meant for AI-assisted development of SAP Cloud Application Programming Model projects.

**Function.** According to the listing, the plugin searches two kinds of material. The first is CDS models, which share the abbreviation CDS with the plugin's name. The second is CAP documentation. The listing puts both in one sentence: "Search CDS models and CAP documentation."

**Listing details.** The marketplace page for CDS MCP gives an install count of 1,296. It has an install entry and a "View source" link for the plugin source.

**Name and scope.** The name CDS MCP contains two abbreviations, CDS and MCP, while the third, CAP, appears in the description and identifies the type of project that the server supports.